**Q: Claude Code won't run my command. It says "The sandbox could not create ... a folder it must protect from the command, because the temp disk is full". What now?**

The cause is stated at the end of the message: the temp disk has no room, so the sandbox couldn't create a folder that it has to protect from the command. In full, Claude Code's message reads `The sandbox could not create <dir>, a folder it must protect from the command, because the temp disk is full`, with the folder's path in place of `<dir>`.

Free space on the temp disk, or repair that disk. After that, have Claude run the same command again.